**Didn't one of Anthropic's customers say the 1M window on Claude Opus 4.6 got rid of compaction entirely?**

The figure quoted was a reduction, not an elimination. A customer featured in Anthropic's 1M context announcement said, "We've seen a 15% decrease in compaction events" with Claude Opus 4.6's 1M-token context window. Compaction is the condensing of context, and it can lose detail. Before the larger window, this customer had to compact as soon as users loaded large PDFs, datasets, or images, "losing fidelity on exactly the work that mattered most." The customer added that its agents now "hold it all and run for hours without forgetting what they read on page one."